Product people, designers and makers who want to learn how to work with AI have a Claude Academy course written for them. It groups these roles under the word "builders" and is called "AI Fluency for builders". Getting started requires 15 minutes, the length of lesson 1, "Welcome to AI Fluency for builders". A 4-minute introductory video is part of that opening lesson.